Rafael keeps four Claude Code desktop sessions open on one accounting app. He wants them all to share a background scene, except the one he uses for risky refactoring.

Anthropic's Theme examples plugin separates a project's theme from a session's own choice:

```
/custom-theme <name>
/custom-theme <name> session
/custom-theme off
/custom-theme off session
```

The first line applies a theme to the project and the third clears it. Other open sessions of the project that have no choice of their own follow at their next turn. The lines ending in `session` affect only the current session, and after `/custom-theme off session` the project keeps its theme.

Rafael sets the project theme once, then runs the `session` form in the refactoring session. He can type the name as `/custom-theme list` prints it or as the theme's title, in any case.